A greeting card startup generates playful verses with Claude. Its code sets a randomness value on every call to make the verses livelier. After the team moves to API version `2026-10-21`, every call fails with a 400 error, and trying a different model doesn't help.

The sampling parameters are the cause. Starting with API version `2026-10-21`, a Messages API request that sends `temperature`, `top_p` or `top_k` returns a 400 error on every model. Any one of the three is enough to trigger it.

The fix is to omit all three and use prompting to guide Claude. With the Anthropic Python SDK, the team describes the tone it wants in the message:

```python
import anthropic

message = anthropic.Anthropic().messages.create(
    model="claude-opus-5-6",
    max_tokens=1024,
    messages=[{
        "role": "user",
        "content": "Write a birthday verse. Be playful and use a surprising image.",
    }],
)
print(message)
```